**Decision guide: does a Claude integration need a preserved-thinking migration?**

Preserved thinking is a Claude API check that ties each `thinking` block to the conversation that produced it. When a transcript is sent back, three parts of the request are compared with what the block's signature recorded: the `system` prompt, the `tools` array and the `messages` array. Three questions tell you whether this creates work.

**Who owns the conversation history?** If Claude Code, claude.ai or Claude Managed Agents manages it, there is nothing to migrate. The same holds for the Claude Agent SDK, on one condition: the system prompt you give it stays the same.

**Does the model run the check?** Only models with preserved thinking do. On those models, an application that builds its own requests needs an audit of every code path that touches `system`, `tools` or `messages` between two requests of one conversation.

**Does a mismatch return a 400?** That depends on the model.

- Claude Fable 5.2, Claude Mythos 5.2 and the 5.6 models enforce the check for every account and offer no record-only mode.
- Claude Mythos 5.1 enforces it by default.
- Claude Fable 5.1, Claude Opus 5.5, Claude Sonnet 5.5 and Claude Haiku 5.5 give no fixed answer while the request field `prefix_mismatch_behavior` is unset. A failing request might get a 400 or might not, and one outcome promises nothing about later requests.

For that last group, either make the history append-only, so that nothing already sent changes, or set `prefix_mismatch_behavior`, which opts the request in. An integration that does neither has to handle both the error and the no-error response.